Lucia's admin page steps through her organization's Workspaces, and to move between pages she digs into the result array and pulls out the IDs of the first and final elements. The code is fragile, and she wonders whether there's a tidier way.

The Claude API's List Workspaces endpoint (`GET /v1/organizations/workspaces`) provides both values at the top level of its response. `first_id` is the first ID in the `data` list, and it can be sent as the `before_id` query parameter to fetch the previous page. `last_id` is the final ID in `data`, and it can be sent as `after_id` to fetch the next page.

Each of these fields is typed as a string or null, so Lucia's code needs a null check before reusing one. She should also remember that `before_id` isn't accepted when the `user_profile_ids[]` filter is present.